Support shrinks as a below-level student works down the page. The first task can carry a block pairing a primary scaffold with a secondary one, provided they are genuinely different modes; the second task has a single, lighter scaffold; from the third task on there is nothing, by design and without comment. No task has more than one scaffold block, it sits right above the task, and the At and Above tiers have no such blocks. This is the R7 fade applied in the English language arts worksheets of `k12-lesson-differentiation`.